**Where in the GCS bucket should I look after sending EFS test requests?**

Open your organization's folder of the bucket and watch this path for new objects:

```
safeguards-data/slab/
```

That is the location to check when you verify an Enterprise Frontier Safeguards (EFS) setup on Claude Models on Google Cloud (Anthropic managed). EFS is in beta. The path sits inside your organization's folder of the Google Cloud Storage bucket that you selected for the workspace. Note the time when the first new object appears there, because you keep sending only test requests until 10 minutes after it. The objects that your tests produce are Sealed Safety Data, so they don't tell you whether Transcripts or Safety Cases arrive.